# Rewrite Versus Uplift: How modernize-verify Builds Fresh Inputs

The Code Modernization plugin's `/code-modernization:modernize-verify` command includes a fresh-input check, in which the legacy code and the modernized code both run on inputs that development did not use. The check differs between two kinds of move. A rewrite rebuilds the code in another technology, and a same-stack uplift moves it to a newer version of the same one. `$system` stands for the system name given to the command.

| Question | Rewrite | Uplift |
|---|---|---|
| What Claude reads to design inputs | `cases.json`, `BUSINESS_RULES.md` and the notes' deliberate deviations | `DELTA_CATALOG.md`, because no rules or cases exist |
| Where the edge cases come from | The rules | The deltas |
| What runs on each input | The legacy code and the new code | The old runtime and the new runtime, with the same driver and flags |

Each kind has details of its own. In a rewrite, an input may hit one of the deliberate deviations recorded in the notes. The command treats that as a difference for a person to approve, not as a defect. In an uplift of a library, one input means one call with one argument set, and it is saved as one output per call or per site.

An uplift also carries two restrictions on how the runs happen. They never take place while the test suite is running. The old side is built from a scratch copy of `legacy/$system` and never inside that folder.

The target is the same for both kinds. After the inputs that the legacy refuses are dropped, at least 10 must be left. Beyond the edge cases already mentioned, Claude is told to add empty values, huge values, unusual order and boundaries, namely zero, the largest size, and one either side of a threshold.